Investment professionals whose firm keeps portfolio data in Addepar can put questions to Claude in plain language and get answers grounded in that data. The connector that makes this possible is Addepar MCP, which appears on the Claude marketplace. Addepar provides it as an MCP connector, and its stated purpose is to carry portfolio data and intelligence into Claude.